To show translators what changed, a localization app snapshots each strings file before and after Claude touches it, then computes its own diff. It also can't tell whether Claude made a new file or replaced one.

With the Claude API's code execution tool, file operations go through the `text_editor_code_execution` sub-tool, and each operation returns its own result type:

| Operation | Result type | Fields |
| --- | --- | --- |
| View | `text_editor_code_execution_view_result` | `file_type`, `content`, `num_lines`, `start_line`, `total_lines` |
| Create | `text_editor_code_execution_create_result` | `is_file_update` |
| Edit | `text_editor_code_execution_str_replace_result` | `old_start`, `old_lines`, `new_start`, `new_lines`, `lines` |

For edits, `lines` is already in diff format, for example `["-  \"debug\": true", "+  \"debug\": false"]`, so the app can display it directly. For creates, `is_file_update` says whether the file already existed.